Volunteers at a community theater built a rehearsal-scheduling assistant on Claude Haiku 5.5. One volunteer exported a finished conversation, every content block included, and emailed the file to a friend so that she could continue it from her personal account.

That file can contain thinking blocks, which are content blocks whose `type` is `thinking`. Claude Haiku 5.5 has adaptive thinking on by default, so its responses can include them even when the request never mentioned thinking. Each of these blocks is tied to an account. It works in the account that generated it, or in an account linked to that one, and nowhere else.

If the friend's account is not linked to the theater's account, the exported blocks will not work for her. The saved conversation should be continued through the theater's account, where the blocks were produced.